Summarizing a document, rewriting a section, adding a section, and repairing formatting are all tasks that Claude can carry out on a Google document once the right connection exists. The same connection lets it handle tables, images, headers, and tabs within the file. These abilities are the ones described for Google Docs, a plugin listed in the Claude marketplace that links the Google Docs service to Claude.